**How do I fetch a Claude file's contents through Google Cloud?**

*My team uses Claude on Google Cloud, the Anthropic managed option. I can't work out where the project and workspace are supposed to go when downloading a file, or what to use for auth.*

Both go in the URL path, and a gcloud access token serves as the bearer token:

```bash
curl https://claude.googleapis.com/v1/projects/$ANTHROPIC_GOOGLE_CLOUD_PROJECT/locations/global/workspaces/$ANTHROPIC_GOOGLE_CLOUD_WORKSPACE_ID/invoke/v1/files/$FILE_ID/content \
    -H 'anthropic-version: 2026-10-21' \
    -H "Authorization: Bearer $(gcloud auth application-default print-access-token)"
```

On Google Cloud (Anthropic managed), the host is `claude.googleapis.com`. The path names your project, the `global` location and your workspace, then `/invoke`, followed by the Download File path `/v1/files/$FILE_ID/content`. The file must be one that a tool generated, such as the code execution tool, or it can't be downloaded.